One to three sentences is the allowance for each of the three sections, Progress, Plans and Problems, in Claude's short team reports. Within that space the writing should be clear, rest on data, include metrics where possible, and keep a matter-of-fact tone that avoids heavy prose. These limits define the style of a 3P update in `3p-updates.md`, part of the internal-comms skill in the anthropics/skills repository.